# Span content limit: 0.75 MB versus about 4 MB

The span content limit is the most content that one OpenTelemetry span from the Claude API or Anthropic SDK holds in Full content mode, where spans include prompts and responses.

| Context to record | Size |
|---|---|
| 200k-token context window of English text | Fits in the 0.75 MB default |
| Full 1M-token context window | About 4 MB |

If your observability platform accepts larger payloads, raise the limit or remove it so that long prompts and responses aren't shortened.